**Checking plugin status or switching to your computer**

To see which Claude Science plugins ended up turned on, visit claude.ai/science. That check is the right step when Claude reports "Some plugins couldn't be added" during setup of the Claude Science beta. A different problem is solved by changing where you work: opening Claude on your computer is the answer when the message reads "A plugin can't currently be added here".